**Q: I found `judge/screen_r2.md` in my `/math-proof:siege` run. A cut-off answer is marked OK there. I take it being unfinished isn't enough to fail screening?**

A: Correct. In the math-proof plugin's siege skill, a partial file from a cut-off worker is screened by the same test as a finished one, and being unfinished is not itself degenerate. The test is whether the file is a genuine attempt at its query. When planning round r, the judge writes its verdicts to `DIR/judge/screen_r{r-1}.md` in the run directory, one line per query of the previous round, in exactly one of these forms:

```
round{r-1}_q{k}: OK
round{r-1}_q{k}: DEGENERATE: one-line reason
```

A query whose status is no answer gets "DEGENERATE: no answer".